**Should "cannot currently evaluate retention overrides for this session" fail my whole Compliance API batch?**

No, defer only that session. This 503 comes from the retrieve or messages endpoint for local sessions, which run on users' machines, and it means a retention or data-handling setting couldn't be evaluated yet. Because the condition can persist for an extended period, the batch shouldn't wait on it. Handle it this way:

1. Skip that session ID and note it for later.
2. Continue exporting the remaining sessions.
3. Retry the skipped session on a later run.
4. Start its messages walk without `page`, since messages page cursors expire 24 hours after the walk's first page.

If the error recurs across runs, contact your Anthropic representative and include the `request-id` response header.